A systems administrator at a law school, Tomasz, is reviewing a permission request for a Zoom app. He sees several nearly identical names that differ only at the end, and he wants to know whose data each one reaches.

The ending is what sets the reach. According to `classic-scopes.md`, the reference of Zoom's classic OAuth scopes (named app permissions) in the Zoom plugin of Anthropic's `knowledge-work-plugins` repository, the Phone SMS, Phone voicemail and Recording scopes share one pattern:

- `:read` views your own data.
- `:write` views and manages your own data.
- `:read:admin` views all users' data.
- `:write:admin` views and manages all users' data.
- `:master` views and manages subaccounts' data.

So Tomasz reads `recording:read` as "View your recordings", `recording:write:admin` as "View and manage all user recordings", and `phone_voicemail:master` as "View and manage subaccounts' call voicemails".